`"block_binding": {"prefix_mismatch_behavior": "drop_block"}` makes the Messages API drop thinking blocks that fail the Claude Opus 5.6 prefix check, the test for edits to content ahead of those blocks. It belongs inside `thinking`, next to `display` if that is set:

```json
{
  "thinking": {
    "type": "adaptive",
    "display": "summarized",
    "block_binding": { "prefix_mismatch_behavior": "drop_block" }
  }
}
```

Send it with the header `anthropic-beta: thinking-binding-controls-2026-08-01`, and repeat both on each remaining request in the conversation. It is a stopgap that can raise output tokens.